**Code review: a hand-written retry loop around the Anthropic Go SDK**

The submitted Go code calls the Claude API, with `ctx` as its context and `params` as an `anthropic.MessageNewParams` value:

```go
client := anthropic.NewClient()
for i := 0; i < 5; i++ {
	_, err = client.Messages.New(ctx, params)
	if err == nil {
		break
	}
	time.Sleep(time.Second)
}
```

**Comment 1: the loop sits on top of built-in retries.** For `client.Messages.New()` and most other methods, the SDK already retries 5xx server errors, 429, 409 and 408 responses, timeouts and connection errors. `option.WithMaxRetries()` defaults to 2, so each pass of the loop may include retries of its own.

**Comment 2: the loop ignores the server's signals.** It repeats every error after a fixed second. On most methods, including this one, the SDK obeys an `x-should-retry` header of `true` or `false` in place of the status. It waits for the time given in `retry-after`, and otherwise uses a short exponential backoff.

**Comment 3: failures are not examined.** A non-success status arrives as `*anthropic.Error`, which exposes the status code, the HTTP request and response, the error body's JSON and a `RequestID` for Anthropic support. Failures from outside the API use other types. A failed connection, for example, is found as a `*url.Error` that might wrap a `*net.OpError`.

**Suggested revision:**

```go
client := anthropic.NewClient()
_, err := client.Messages.New(ctx, params, option.WithMaxRetries(5))
if err != nil {
	var apierr *anthropic.Error
	if errors.As(err, &apierr) {
		println("Request ID:", apierr.RequestID)
	}
	panic(err.Error())
}
```

The per-request option raises the count for this call only. If the application must own all retry logic, build the client with `anthropic.NewClient(option.WithMaxRetries(0))`, which disables the SDK's retries.